A help-desk technician at a nonprofit is handed a ticket with two values for the Claude desktop app: a "Google Cloud project ID" and a "Claude workspace ID". She is about to enter the project under the Vertex AI settings but sees no Vertex key named for a workspace.

Claude Desktop on 3P (third-party) has two dedicated managed-configuration keys with exactly those names in the app. `inferenceAnthropicGoogleCloudProjectId` is the "Google Cloud project ID", and `inferenceAnthropicGoogleCloudWorkspaceId` is the "Claude workspace ID". They are separate from the `inferenceVertex*` keys, where the project key is `inferenceVertexProjectId` and the app calls it "GCP project ID".

Both are Connection keys that also work with the Admin Console. Unless a label in a key's entry says otherwise, she can set them by MDM (mobile device management) profile, local configuration file or bootstrap server.